**Keeping the blocks while relaxing the approved list**

Lucia supports a university research computing group. Researchers add experimental MCP servers to the Claude desktop app, and the managed approved list keeps stopping them in the Code tab. She would like those sessions to honor only the list of forbidden servers.

The managed string setting `desktopMcpServersListScope` (Claude Desktop v6.28899.2 or later) controls this. With `"code"`, which is also what unset means, local Code tab sessions check user-added servers against both the `allowedMcpServers` allowlist and the `deniedMcpServers` denylist. With `"off"`, those sessions check the denylist only, so the name does not mean that all checking stops.

```json
{
  "desktopMcpServersListScope": "off"
}
```

Placement matters, because Claude Desktop can read a misplaced `"off"` as `"all"`. Lucia sets it in server-managed settings or an MDM or OS-level policy, and keeps `managedSourcesBehavior` from being `"merge"` in any managed source.